Take a model with a 200k-token context window, an input of 190,000 tokens, and a `max_tokens` value of 20,000. The total is over the window size, yet on Claude 4.5 models and newer the Claude API accepts the request and starts generating. A short answer never touches the limit. An answer long enough to use up the remaining room is cut off at that point, and the response carries `stop_reason: "model_context_window_exceeded"`.